# Email Benchmarks in the Performance-Report Skill

The marketing plugin in Anthropic's knowledge-work-plugins repository contains a skill called performance-report, which guides Claude in building marketing reports. Its reference, "Metric Definitions and Benchmarks", spans six areas: email marketing, social media, paid advertising (search and social), SEO/organic search, content marketing, and overall marketing/pipeline. Every metric comes with a definition and a note on what it tells you. Email is the only area that also has benchmark ranges.

Two email measures divide by emails sent and describe the list itself. Delivery rate, emails delivered over emails sent, is benchmarked at 95-99% and indicates list health and sender reputation. Bounce rate, bounces over emails sent, has a benchmark of under 2% and speaks to list quality and data hygiene.

Engagement measures mostly divide by emails delivered. Open rate counts unique opens against deliveries, with a range of 15-30%, and reflects the subject line and the sender. Click-through rate counts unique clicks against deliveries, with a range of 2-5%, and reflects content relevance and how well the call to action (CTA) works. Click-to-open rate (CTOR) changes the denominator to unique opens, has a range of 10-20%, and shows the quality of the email's content for the people who opened it.

The remaining measures cover outcomes and audience size. Unsubscribes over emails delivered is benchmarked below 0.5%, and conversions over emails delivered at 1-5%. List growth rate subtracts unsubscribes from new subscribers, divides by the total list, and is benchmarked at 2-5% monthly. Revenue per email, total revenue over emails sent, has no fixed range, and the skill marks its benchmark as "Varies".